**Copying shell commands out of chat replies**

Marco's video-archiving service asks Claude how to rename and convert batches of files. His script then hunts through the reply for anything that looks like a terminal command and runs it. Sometimes it picks up an explanatory example by mistake.

The Bash tool on Claude Platform is the fit for shell work like this. It has a schema, meaning a defined shape for the tool, which gives Marco something fixed to build against in place of scraped prose. It also has a reference implementation, so he can begin from existing code instead of designing the handler from nothing.

The Bash tool comes with security considerations, and they belong in the plan from the start. Marco's order of work is to adopt the schema, base his handler on the reference implementation, and go through the security considerations before connecting it to the machine that holds the archive.